After a week of stitching together a virtual screen, click scripts and API calls, a bike-share operator's developer still can't tell which piece is broken. He wants a setup that is known to work, to compare his own against.

Anthropic publishes a complete working example of the computer use tool, which gives Claude screenshot, mouse and keyboard control of a desktop. The reference implementation is at https://github.com/anthropics/claude-quickstarts/tree/main/computer-use-demo and has four parts:

- `Dockerfile` defines a containerized environment suitable for computer use.
- `computer_use_demo/tools` holds the implementations of the computer use tools.
- `computer_use_demo/loop.py` is the agent loop, which calls the Claude API and runs the tools.
- A web interface covers the container, the loop and the tools.

To try `computer_toolset_20260801` there, he chooses a model that supports it and then selects the toolset under **Tool Versions** in the web interface's sidebar.